Two developers working in different languages will need their own install commands before tracing Claude Platform calls with OpenTelemetry from the SDK. Each also has a tracer provider to set up, and each has SDK options as well as environment variables available. These steps and settings make up OpenTelemetry SDK tracing, detailed at `https://platform.claude.com/docs/en/manage-claude/opentelemetry/sdk.md`.